**Q: I've been hunting for a task budget option while importing `Anthropic.Models.Messages` and I'm coming up empty. Am I looking in the wrong place in Claude's C# SDK?**

Yes. Task budgets are a beta feature in the Claude API C# SDK, so their types are the `Beta`-prefixed ones that go with `Anthropic.Models.Beta.Messages`. You build a `BetaOutputConfig` and set its `TaskBudget` property to a `BetaTokenTaskBudget`, in this shape, with `...` standing for the budget's members:

```csharp
new BetaOutputConfig { TaskBudget = new BetaTokenTaskBudget { ... } }
```

The request carrying it is sent through `client.Beta.Messages.*`. That path needs the beta namespace's `MessageCreateParams`, so change the `using` line along with the client call.